Three pieces need assembling in a car-repair diagnostic chat: a freshly returned summary of the early troubleshooting, two recent exchanges that were held back, and the mechanic's new question about a misfire. The developer is also tempted to tidy the held-back replies by removing Claude's thinking blocks.

Keep-tail compaction on the Claude API (beta, header `compact-2026-09-04`, on supported models such as `claude-opus-5-6`) fixes the order. The returned compaction block goes first. The kept turns follow exactly as they stand in the history, thinking blocks included, so nothing should be stripped or reworded. The new `user` message comes last. In Python, where `summary` is the compaction response and `recent` holds the kept messages:

```python
history = [{"role": "assistant", "content": summary.content}, *recent]
history.append({"role": "user", "content": question})
```

On a model with preserved thinking, the kept thinking stays valid only while the conditions for kept thinking hold.